**Comparison: BigQuery and PostgreSQL in the `sql-queries` Error Checklist**

A SQL dialect is one database system's variant of the language. The debugging checklist in the `sql-queries` skill, which ships in the Data Analyst plugin of anthropics/knowledge-work-plugins, names two dialects when it explains why queries fail: BigQuery and PostgreSQL.

| Error type | General instruction to Claude | Dialect note |
|---|---|---|
| Syntax error | Check for dialect-specific syntax | `ILIKE` is not available in BigQuery; `SAFE_DIVIDE` is only in BigQuery |
| Column not found | Verify names against the schema for typos and case | PostgreSQL is case-sensitive for quoted identifiers |
| GROUP BY error | Put all non-aggregated columns in GROUP BY | BigQuery allows grouping by alias |

BigQuery appears as both the dialect that lacks a feature and the dialect that alone has one. The skill lists `column ILIKE '%pattern%'` as case-insensitive pattern matching for PostgreSQL and also shows it for Snowflake, so a query carried from either system to BigQuery cannot keep that operator. In the other direction, a BigQuery query that uses `SAFE_DIVIDE` cannot keep that function when it moves elsewhere.

The second case touches another checklist item. For division by zero, the skill offers two remedies: wrap the divisor as `NULLIF(denominator, 0)`, or use the safe division that a particular dialect provides. Outside BigQuery, `SAFE_DIVIDE` is not among the options.

PostgreSQL's note concerns names rather than functions. When PostgreSQL reports a missing column and the identifier is quoted, its letter case has to be compared with the schema along with its spelling.